The environment picker appears in the session-start UI when a developer begins a Claude Code cloud session. It lists Anthropic-hosted environments alongside any environments the organization has created. A self-hosted environment, which executes sessions on the organization's own infrastructure and is in public beta for Team and Enterprise plans, is set up once. It then appears in the picker on every supported surface.